**Setting up key and storage webhooks without code**

Someone holding the `admin` organization role does not need Admin API requests to manage endpoints that receive Anthropic's encryption key events or customer-owned storage events. The Claude Console offers the same management for these organization webhooks (beta, Claude API). Copy the signing secret as soon as it appears, on creation or on replacement, because it is shown only once. The place to go is platform.claude.com/settings/webhooks, on the tab labeled **Organization**.